An organization that requires Claude Code's Bash commands to be sandboxed can make the sandbox a condition of startup on managed machines. The cost is that Claude Code won't launch on any platform where the sandbox is unsupported. The configuration goes in `managed-settings.json` and combines `enabled` with the `sandbox.failIfUnavailable` key:

```json
{ "sandbox": { "enabled": true, "failIfUnavailable": true } }
```

Managed settings aren't the only place for this key. Every settings file accepts it, although project settings (`.claude/settings.json`) and local settings (`.claude/settings.local.json`) are subject to limits.